**Spotting regressions in a plugin eval report**

A red left edge in the HTML report from `claude plugin eval` flags a test case where the Claude Code plugin scored lower than the no-plugin baseline, that is, a negative `Δ`. Scrolling for that marker is a quick way to find regressions. The edge belongs to the case card, which also displays the case's `Δ`, its with-plugin score, and a bar ticked at the threshold.